An app that takes live Zoom video over RTMS can ask for it as JPG frames, as PNG frames or as H.264. JPG is requested with the number 5, PNG with 6 and H.264 with 7. The number 3, in a separate field, asks for video of the single active speaker. These codes, listed in the RTMS SDK quickstart of the partner-built Zoom plugin in anthropics/knowledge-work-plugins, go in the `codec` and `dataOpt` fields of `client.setVideoParams` in the `@zoom/rtms` SDK.

```javascript
client.setVideoParams({ contentType: 3, codec: 6, resolution: 2, fps: 5, dataOpt: 3 }); // PNG
```